**Avoiding duplicate prompts when an MCP server version changes mid-call**

A user who has already answered a prompt should not have to answer it again because a server was redeployed between attempts. Suppose a client supplies "github_login" and "google_login", but its retry hits an upgraded instance that replaced "google_login" with "microsoft_login". That instance asks for the one input it lacks in a further incomplete response, and preserves the "github_login" answer without server-side storage by sending it along in the `requestState` field. Model Context Protocol proposal SEP-2322 (Multi Round-Trip Requests, created 2026-02-03, status Final) describes this as its rolling-upgrade use case.